Turning on citations for a PDF uploaded through the Claude Files API, or labeling it with a name like "Q4 Report", happens in the Messages API content block that references the file. Neither setting is required. With the Anthropic Python SDK, add `"citations": {"enabled": True}` for citations and `"title"` for the label to the `document` block, where `uploaded.id` is the ID returned at upload.

```python
block = {"type": "document", "source": {"type": "file", "file_id": uploaded.id}}
block["citations"] = {"enabled": True}
block["title"] = "Q4 Report"
```